`ExternalHyperlink` is the `docx` JavaScript library's class for a link to an outside address. It takes a `children` array holding the visible text and a `link` string holding the URL, and it sits among a Paragraph's children. The DOCX Library Tutorial (`docx-js.md`) in the resume-generator demo of anthropics/claude-agent-sdk-demos gives this example, styling the text run as `"Hyperlink"`:

```javascript
new Paragraph({
  children: [new ExternalHyperlink({
    children: [new TextRun({ text: "Google", style: "Hyperlink" })],
    link: "https://www.google.com"
  })]
})
```